JSON-RPC error `-32602` (Invalid params), paired with `400 Bad Request` when the transport is HTTP, is the mandatory reply of a Model Context Protocol (MCP) 2026-07-28 server to a request that omits a required per-request metadata field. Such a request counts as malformed. Because servers work out the protocol version and client capabilities from the request alone, with no earlier connection state, each request MUST carry two keys in `_meta`. They are `io.modelcontextprotocol/clientCapabilities`, of type `ClientCapabilities`, and `io.modelcontextprotocol/protocolVersion`, a string like `"2026-07-28"`.